# Glossary: states and labels around pausing a self-hosted agent

These terms apply to self-hosted Claude Managed Agents servers.

**`pausing`**: The agent's `status.type` right after a pause request. In this state any worker can still start a queued command or file write.

**`paused`**: The state to wait for before unpausing. Unpausing earlier can let a worker run an open tool call with no client message, or let the agent answer an earlier message.

**`active`**: The `status.type` returned by `POST $ANTHROPIC_BASE_URL/v1/agents/{agent_id}/unpause`, sent with the `x-api-key`, `anthropic-version: 2026-10-21`, and `anthropic-beta: managed-agents-2026-04-01` headers.

**Interrupted**: How the session history can show a call after a pause. It doesn't prove that nothing happened. For commands and file writes, stop the sandbox and check whether the last tool calls took effect. MCP and custom tool calls already sent can finish, so stop your application and check the tool's own records.

**Automatic pause**: A pause from risk detection. Only an administrator can lift it, and the next check can pause the agent again.

**Resume**: The label that the server's console uses for unpausing.

**`session.thread_status_running`**: The event to look for after sending a `user.interrupt` to end an unfinished turn. Wait a few seconds, read the status, and list events with `order` (`Order` in C# and Go) set to `desc`. Repeat until the session is `idle` and no such event is newer than the last interrupt.

**`budget_reached`**: A `stop_reason.type` value. When the session is `idle` and its newest `session.status_idle` event carries this value, you can also stop repeating the interrupt.